Pointing Claude at a hosted picture, or reusing an upload through its Files API `file_id`, saves embedding the image in each request, but those two options are missing on some platforms. There, every image has to travel inside the request body as base64-encoded data in an `image` content block. This restriction on Claude vision covers exactly three platforms: Claude Models on Google Cloud (Google managed), Amazon Bedrock, and Amazon Bedrock (bedrock-runtime). Code written for any of them uses the `base64` source type in place of `url` or `file_id`.